# Describing Situations: The Principle Behind Agent Triggering

Triggering is the decision to dispatch an agent for a piece of work. According to the agent triggering guide in the plugin-dev toolkit for Claude Code plugins, agents trigger reliably when their files contain prose descriptions of the situations they should respond to. The guide's best-practices summary turns that conclusion into habits. The `description:` field stays flat prose and only summarizes the trigger scenarios briefly. Fuller scenarios belong in a body section titled "When to invoke", written as prose bullets. Together they should cover explicit triggering, where the user asks directly, and proactive triggering, where the assistant acts without being asked. Output format is kept apart from the trigger scenarios.

The guide's documentation agent template shows these habits in use. It is meant for writing or improving documentation for code, especially APIs:

```yaml
description: Use this agent when you need to write or improve documentation for code, especially APIs. Typical triggers include the user asking for docs on a specific function or endpoint, and proactive documentation generation after the assistant adds new API surface. See "When to invoke" in the agent body.
```

```markdown
## When to invoke

- **Explicit doc request.** The user asks for documentation for a specific surface (function, endpoint, module).
- **Proactive docs for new API surface.** The assistant has just added new API endpoints or public functions without docstrings.
```

One bullet is explicit and the other proactive, and neither specifies how the finished documentation should be laid out.

The situations described also have to be ones the agent can handle. When an agent triggers in the wrong scenarios, the guide advises checking whether the body scenarios match the agent's actual capabilities, and then rewriting them to match what the agent actually does.